**Changing the page size when listing Plugin versions**

A request for a Plugin's versions uses a page size of 20 unless the caller asks for another number. Any size from 1 to 1000 can be chosen. The control for this is the optional `limit` query parameter of List Plugin Versions (`GET /v1/organizations/plugins/{plugin_id}/versions`), which is part of the Plugins API that Anthropic makes available only to Claude Enterprise organizations.